One hand on the arrow keys is how Ingrid, a freelance web developer, likes to navigate. A mod has drawn a row of buttons over her Claude Code prompt, and she is about to write custom shortcuts so she can avoid Tab and Enter there.

She doesn't need to. The buttons are in the band above the prompt, and the `AbovePrompt` keybinding context is active when the band, or a button in it, has keyboard focus. In that context, Right also runs `abovePrompt:next` and Left also runs `abovePrompt:previous` by default, so the arrows focus the next or previous control just as Tab and Shift+Tab do. Space also runs `abovePrompt:press`, the action bound to Enter, and presses the focused button.

Ingrid enters the band with Ctrl+X Tab (`abovePrompt:focus`), steps along with Right, presses Space, and returns to the prompt with Escape.